**Q: We're on a Claude Team plan. Any member can just switch on the Google Docs, Sheets, and Slides connectors themselves, right?**

Not as the first step. To edit Google files from Claude, a user turns on the Google Docs, Sheets, and Slides connectors, but on Team and Enterprise plans an owner or primary owner has to enable those connectors first. The connectors, released in beta on October 6, 2026, are what Claude uses to create and edit Google files from a chat, so on your plan the order is owner or primary owner first, then the user.